**Clicking where the cursor already is**

A click request can arrive from Claude with no position in it, and that request is valid: it means clicking wherever the pointer currently sits. Python code that assumes the key exists would fail on such a call, so fetch the value with `.get`, which yields `None` when it is absent.

```python
def handle_left_click(tool_input):
    coordinate = tool_input.get("coordinate")
    if coordinate is None:
        return "clicked at current cursor"
    x, y = coordinate
    return f"clicked at ({x}, {y})"
```

Both branches are needed because `coordinate` is optional for `left_click` in the Claude API's computer use toolset, `computer_toolset_20260801`. A real handler also performs the click.